`allowedProviders`, a key in Claude Code managed settings (the policy an organization deploys to developer machines), is an allowlist of API providers. A value that is present but invalid is enforced as an empty allowlist until it is fixed. Every API provider is then refused, and Claude Code doesn't start on that machine. The outcome is milder when only an individual entry isn't a known provider name: Claude Code drops that entry, reports it, and enforces the rest of the list.